**Running recurring work against a local folder**

For Claude Cowork to reach a folder on your computer during a recurring run, the Claude desktop app has to be open and the machine has to be powered on and awake. That requirement matters for jobs like checking a local Controls folder each weekday morning. Such a job is a scheduled task, which you start either from Scheduled in the sidebar or by asking Claude in conversation to set one up.